# Code review: a macOS profile for Claude Desktop gateway sign-in with Okta

An administrator submitted these `.mobileconfig` keys so that Claude Desktop users sign in to the company's LLM gateway with their Okta accounts:

```xml
<key>inferenceGatewayAuthScheme</key>
<string>sso</string>
<key>inferenceGatewayOidc.clientId</key>
<string>YOUR_CLIENT_ID</string>
<key>inferenceGatewayOidc.issuer</key>
<string>https://YOUR_ORG.okta.com/.well-known/openid-configuration</string>
```

**Deprecated switch.** `inferenceGatewayAuthScheme: "sso"` is deprecated. Replace it with `inferenceCredentialKind` set to `interactive`.

**Wrong key shape.** `inferenceGatewayOidc` is a single MDM key holding a JSON string, so dotted keys like `inferenceGatewayOidc.clientId` are incorrect. Single sign-on needs both `interactive` and `inferenceGatewayOidc`. Without the second key, `interactive` selects another mode, in which the gateway itself is the authorization server.

**Metadata URI used as issuer.** An address ending in `/.well-known/openid-configuration` is Okta's **Metadata URI**. The issuer is `https://YOUR_ORG.okta.com`, or `https://YOUR_ORG.okta.com/oauth2/AUTH_SERVER_ID` for a custom authorization server. Loading the metadata URI in a browser shows the right value in the `"issuer"` field.

**Missing port.** Okta accepts only an exact redirect URI match, including the port. The Okta side needs a **Native** application with the **Authorization Code** and **Refresh Token** grant types and a fixed-port URI such as `http://127.0.0.1:53180/callback`. The profile must carry that port, and the second redirect URI for Claude Code in the terminal uses it too.

The corrected keys:

```xml
<key>inferenceCredentialKind</key>
<string>interactive</string>
<key>inferenceGatewayOidc</key>
<string>{"issuer":"https://YOUR_ORG.okta.com","clientId":"YOUR_CLIENT_ID","redirectPort":53180}</string>
```

To avoid hand-writing the JSON, fill in the client ID, **Issuer URL** and **Redirect port** under **Gateway SSO IdP (OIDC)** in the app's configuration window and use **Export**, which produces the correct format.